A developer on a greenhouse monitoring product needs to attach nested data, two lists under two keys, as an extra body field on a Claude request from Java. Her draft concatenates braces and quotes into a string by hand.

The Anthropic Java SDK represents raw JSON with `com.anthropic.core.JsonValue`, and the most direct way to create one is `JsonValue.from(...)`. It accepts `null`, booleans, numbers and strings. A `List` becomes a JSON array, a `Map` becomes a JSON object, and the two nest arbitrarily:

```java
JsonValue nullValue = JsonValue.from(null);
JsonValue booleanValue = JsonValue.from(true);
JsonValue numberValue = JsonValue.from(42);
JsonValue stringValue = JsonValue.from("Hello World!");
JsonValue arrayValue = JsonValue.from(List.of("Hello", "World"));
JsonValue objectValue = JsonValue.from(Map.of("a", 1, "b", 2));

// { "a": [1, 2], "b": [3, 4] }
JsonValue complexValue = JsonValue.from(Map.of("a", List.of(1, 2), "b", List.of(3, 4)));
```

The last form matches her data and can go into `putAdditionalBodyProperty()` on the params builder.